**We run a parent organization with several child organizations on Claude Enterprise. What's shared between them, and what do I configure separately?**

Groups and SCIM sync, the mechanism that pulls groups from your identity provider, are managed at the parent organization level and shared across all child organizations. A group membership change or a SCIM resync therefore propagates to every child under that parent.

Role assignments and spend limit assignments are configured independently in each child organization. Assigning a group to a custom role or setting a spend limit in one child doesn't affect the others, so you set those up in each child where you want them.